**Owner's checklist: Claude artifacts after a departure (Team and Enterprise plans)**

☐ **Expect sharing to continue.** Artifacts shared with your organization remain shared after their creator leaves. On Team plans they stay on Explore. On Enterprise plans they stay on Explore only if someone turned on "Show on Explore," an owner added them, or they're featured. An owner or Admin can remove them.

☐ **Ask the creator to stop sharing before leaving.** The route is to open the artifact, click "Share," and choose "Only people invited" under Who has access. Individual people come off by opening their access level and selecting "Remove."

☐ **Step in afterward if needed.** An Owner or Primary Owner opens Organization settings > Artifacts, finds the artifact by name under Published artifacts, and picks "Stop sharing with [organization name]" or "Delete" from its menu.

☐ **Review outside access.** An artifact set to "Anyone with the link" opens for whoever has the link, including people outside the organization. Owners can remove outside access to individual artifacts. Turning off External sharing disables these links until it's turned on again, except for artifacts an owner has allowed individually.

☐ **Handle legacy artifacts separately.** Legacy artifacts, which are made in a chat and shared on these plans with "Share & copy link," don't appear under Published artifacts. Only their creator can unshare them, and they can't be transferred. Two options remain after a departure: add the person back with the same email address so they can unshare the artifact, or, on Enterprise plans, permanently delete the chat it was made in through the Compliance API.